A helpdesk software vendor has Anthropic's approval to pass the safeguards program on to its customers. It runs two organizations: one carries customer traffic, the other hosts staff tools. The developer wants one runbook entry on when Anthropic staff access gets recorded.

She needs two entries. Access Transparency records Anthropic personnel access to covered data. When a company offers Enterprise Frontier Safeguards (EFS, in beta) to its customers, different Access Transparency rules apply, and only in the organization carrying the customers' traffic. This holds on Claude Platform, Claude Models on Google Cloud (Anthropic managed), and Claude Platform on AWS.

Her staff-tools organization on Google Cloud (Anthropic managed) keeps the usual rule. There, Access Transparency turns on per workspace when EFS is turned on, a customer-managed key is attached, or Anthropic Human Review is turned off.